**Q: Quick sanity check before I hand over our root: how large can the CA file be for MCP tunnels in Claude Enterprise, and what can be inside it?**

At most 8 kB. The file must hold one certificate, PEM-encoded, so a bundle of several certificates doesn't meet the requirement. That certificate is your certificate authority (CA): a private, self-signed root dedicated to the tunnel.

While you have the file open, confirm the signature too. A Claude Enterprise MCP tunnel requires SHA-256 or stronger on the CA certificate. Do these checks yourself, since a successful upload doesn't prove that the CA meets all of its requirements, and also check any server certificate that you issue from it.